The associated company record is where the lead-triage skill in Anthropic's small-business plugin reads company fit in HubSpot. From it the skill pulls `name` for display, `industry`, `numberofemployees` for exact headcount, and `hs_employee_range` as a fallback when `numberofemployees` is empty. The skill's HubSpot reference explains why: `industry` and `numemployees` exist on the contact object but are almost never filled in, and the contact's `company` field is usually empty. Contact-level `industry` / `numemployees` are used only if a lead has no associated company at all.